**Archived memory stores and the Anthropic Terraform provider**

An archived memory store is no longer managed by Terraform once someone has archived it outside the configuration. From that point, `terraform destroy` finishes successfully, yet the Claude Managed Agents store stays in place along with any documents it still holds. Cleanup has to go through the API in two steps. First, list stores with `include_archived` to find the store's ID. Second, delete the store by that ID.